Near month end, a heating contractor has three loose ends: a bill he thinks he has seen before, a delivery with no bill, and a phone photo spoiled by glare. The ap-processor skill in Anthropic's small-business plugin has example wording for each.

A duplicate is one invoice number turning up twice:

> Ferguson inv 88231 appears twice — emailed 3/2 as a PDF and again on the March statement. Same invoice number. One of them is a copy.

Goods received but never billed matter for timing:

> Receiving ticket 2201 from Ferguson, 3/14, has no matching bill. Either it is coming or it was missed. Worth knowing before the month closes.

An unreadable total holds the bill back until the figure is supplied:

> Photo of a Watsco invoice, total unreadable from glare. Vendor and date are clear. I need the total before this can be staged.